`offline_access` is the scope tied to a linked customer's refresh token in Linked billing, a beta feature of Claude Platform OAuth, and it can't share a request with the deprecated `org:billing_attribution`. A pushed authorization request holding both gets `invalid_scope`. The approval that gives a customer their own tokens therefore omits the deprecated scope and asks for:

```
billing:attribution offline_access
```

The app needs both scopes turned on in its **Permissions** tab, plus a default workspace, before this approval.